**You edited the agent and the session didn't change**

An edit to the underlying agent goes through while a workflow run is open in Claude Managed Agents (beta), yet the session keeps the copy it already has. Workflow runs are executions of programs that agents write to run many agents. Updating the session directly has to wait until every run has sent `workflow_run.status_ended`, which you can hasten by asking the agent to stop them. Before that, nothing in the request applies, not even `budget`, if it also includes `agent`.